Before adding Claude to a multiplayer text adventure, a Java developer plans a home-made set of worker threads. The game loop must keep running while narration arrives bit by bit, and she assumes she has to move the reading off the loop's thread herself.

The Anthropic Java SDK already handles this for asynchronous streaming. By default, it uses a dedicated cached thread pool `Executor` to stream without blocking the current thread. That pool is per client, so each client has its own. No executor argument is needed:

```java
AnthropicClient client = AnthropicOkHttpClient.fromEnv();

client.async().messages().createStreaming(params).subscribe(chunk -> {
    IO.println(chunk);
});
```

Here `params` is the `MessageCreateParams` request for the narration. If she later wants other threads, she can pass an `Executor` as the second argument of `subscribe()` or set `streamHandlerExecutor` on the client builder. On JDKs before 25, `System.out.println` replaces `IO.println`.